**Retiring a resource you no longer need**

Removing a memory store's YAML file from the repository doesn't retire the Claude API resource: the next sync warns you and leaves it where it is. Giving a file a new name has a similar effect, since the new name declares a fresh resource and the earlier one lingers. Cleanup is an explicit step that archives the orphaned resource, or deletes it when it's a skill. Request it by adding `--prune` to `ant apply`, available in `ant` CLI 1.30.0 and later.